Twelve people at a bike-rental startup can publish improved instructions for the Claude agent that answers riders' questions about docking stations. The lead developer wants them to keep publishing without riders receiving every experiment.

Those instructions are an Agent Skill, a directory containing `SKILL.md` and any bundled files, uploaded through the Skills API. The setting that matters is `version`. When a request leaves `version` out, it runs the latest version of the Skill. An upload from any member of the workspace therefore changes what the production agent runs immediately, with no release of application code.

To stop this, the developer pins every Skill that production uses to one specific version. Colleagues can go on uploading, and the rider-facing agent moves to a newer version only when the pin is changed, after the full evaluation suite and a full security review.